In a podcast analytics chat, Claude builds a cleaned listener table during the first question. On the follow-up question, the file is nowhere to be found. The developer has started asking Claude to rebuild it on every turn.

The explanation lies in how the Claude API's code execution tool assigns containers, the sandboxes where Claude's Bash commands and file operations run. By default, each request gets a new container. A request runs in an earlier container only when the developer passes that container's ID back.

The ID is in the earlier response: the top level holds a `container` object, and its `id` is the value to keep. The podcast app should store that `id` with the conversation and pass it back on the follow-up request. That request then reuses the container where the table was written, and the rebuild step can go.